**After updating Claude Code, the scheduled tasks I saved earlier stopped running in new sessions. Is something broken?**

That was a deliberate change in Claude Code 2.1.329 (November 19, 2026). In new signed-in sessions, most scheduled tasks saved by earlier versions need scheduling again. The exception is the session the tasks belong to: reopening it with `--resume` still runs them.

A related change in the same release affects how you leave a session. Choosing 'Exit and stop tasks' was changed to end that session's scheduled tasks so that they don't run again on resume. One caveat applies: if you exit while Claude is responding, the option doesn't end them in this way.